"Step names" is the last of six questions in the Presentation Pass Prompt, which Anthropic's math-olympiad skill uses to rewrite verified proofs. Steps are to be both numbered and named, as in "Step 3: Fourier inversion and translation invariance." The prompt calls the name "a promise to the reader about what this block accomplishes." Reductions get explicit signposts such as "We are reduced to showing that…". The prompt's stated aim is that a strong grad student could reconstruct every suppressed detail and a professor could skim the step names alone and nod.